At a concert ticketing company, every outbound call passes through a proxy that strips any HTTP header not on an approved list. A developer adding seat-demand forecasts, computed by Claude in a sandbox, starts drafting a request to approve `code-execution-2025-05-22`, a value remembered from an older project.

The request can be dropped. That value is the beta header of the legacy, Python-only version of Claude's code execution tool, `code_execution_20250522`. From `code_execution_20250825` onward the tool requires no beta header, which also holds for `code_execution_20260120` and for the latest version, `code_execution_20260521`. The Messages API request only has to list the tool. In the Python SDK, with Claude Opus 5.6:

```python
client = anthropic.Anthropic()

response = client.messages.create(
    model="claude-opus-5-6",
    max_tokens=4096,
    messages=[{"role": "user", "content": "Fit a trend to daily sales of 120, 180, 260 and 410 seats"}],
    tools=[{"type": "code_execution_20250825", "name": "code_execution"}],
)
```